`AnthropicOkHttpClient.fromEnv()` builds the default client of the Anthropic Java SDK. The class is imported from the package `com.anthropic.client.okhttp`, and the method is called with no arguments because it picks up credentials from the environment. The returned object is the entry point for later calls, including the beta Claude Managed Agents calls such as `client.beta().agents()`.

```java
import com.anthropic.client.okhttp.AnthropicOkHttpClient;

var client = AnthropicOkHttpClient.fromEnv();
```